# Design note: a small client for the Claude Tag bundle endpoints

This note describes an internal client that inventories and edits Claude Tag bundles, the sets of credentials and domain entries that Claude uses in Slack. It targets the Claude Tag API, which is in beta and open to organizations on a Claude Enterprise plan.

**One request helper.** All paths begin with `https://api.anthropic.com/v1/organizations/claude_tag`. The helper adds `x-api-key`, `anthropic-version: 2026-10-21` and `anthropic-beta: experimental-claude-tag-2026-10-21` to each call, and `content-type: application/json` to calls with a body. Without the beta header, every endpoint returns `404`.

**One pager.** A list returns 20 items by default. The pager passes the response's `next_page` value back as `page`:

```bash
curl \
  "https://api.anthropic.com/v1/organizations/claude_tag/bundles?page=$NEXT_PAGE" \
  -H "x-api-key: $ANTHROPIC_API_KEY" \
  -H "anthropic-version: 2026-10-21" \
  -H "anthropic-beta: experimental-claude-tag-2026-10-21"
```

**Bundles.** `GET /bundles` lists and `POST /bundles` creates. On `/bundles/{bundle_id}`, `GET` reads the name, description and instructions, and `POST` changes them. The client has no delete method, because a bundle is deleted in claude.ai.

**Credentials and domains.** These share a shape, so one class serves `/bundles/{bundle_id}/credentials` and `/bundles/{bundle_id}/domains`. On the collection, `GET` lists and `POST` adds. On `/{id}`, `GET` reads, `POST` updates and `DELETE` removes. Removing a credential removes its secret and can't be undone, so the client asks for confirmation.

**Targets.** A target is a channel or workspace that a bundle is attached to. `GET /bundles/{bundle_id}/targets` lists them, `POST` attaches, and `DELETE /bundles/{bundle_id}/targets/{id}` detaches. The client records the `id` from each attach response, since detaching uses that value.